**A note to a new teammate, before your first model switch**

You asked why we don't simply change `model` on our Claude Managed Agents (beta) agent the day a Claude model ships. The edit is small, but five pieces of preparation come ahead of it.

First, access. Confirm that our workspace can use the model, that its rate limits are high enough, and that it meets any data retention requirement the model has. Don't expect the update to catch the last one. It can go through without the required retention, and the trouble shows later as a `session.error` event when a session calls the model.

Second, prompts. Read the new model's prompting guide and draft changes to the system prompt, the skills and the messages that we send.

Third, refusals. Our client must recognize a refused turn when `session.status_idle` arrives.

Fourth, progress updates. We show users the text that the agent writes between tool calls. On some models, Claude Opus 5.5 among them, a longer passage might come through as an `agent.thinking` event, which carries no text, where we expected `agent.message`. The remedy is in the prompt: ask for each update in one short sentence.

Fifth, a trial. Make a copy of the agent and give it the new model, your draft prompts, the model settings you intend to send, and the advisor you chose (an advisor is a second model that the agent consults). Put our usual tasks through both the original and the copy, then compare results, cost and latency.

Only after all five do you update the real agent.